Four decoded values sit in the terminal of a developer whose subtitle-polishing service can't authenticate to the Claude API, and it isn't obvious which one is wrong.

They come from a JWT-SVID, the short-lived token that Idira Secure Workload Access (SWA) issues and that Workload Identity Federation exchanges for an Anthropic access token. Compare them with these:

| Field | Expected value |
| --- | --- |
| `iss` | The issuer URL you registered |
| `sub` | The SPIFFE ID that your federation rule matches |
| `aud` | Contains `https://api.anthropic.com` |
| lifetime (`exp` minus `iat`) | `3600` seconds or less, unless you raised the issuer's maximum |

If `aud` is the one that differs, request the JWT-SVID with the Anthropic audience. In Python with py-spiffe, and with `SPIFFE_ENDPOINT_SOCKET` set:

```python
from spiffe import JwtSource

svid = JwtSource().fetch_svid(audience={"https://api.anthropic.com"})
```

For the other three fields, apply the fix for the failure reason shown on the Claude Console's **Authentication events** tab.